How can a website tell what a shopper wants when the shopper never types a word? A UX researcher putting that question to Netomi would get CEO Puneet Mehta's answer: three sources of context. They are what's happening in the world, what the brand already knows about the customer, and how the customer behaves during the visit. His examples include a traveler who compares the same two itineraries again and again, or who spends more time on seat availability than on ticket prices. Netomi brings these signals together within each brand's privacy and consent policies and keeps refining its picture of the customer's circumstances as the visit goes on. When something is genuinely ambiguous, the AI can ask a quick question right there in the experience.